**I'm writing a parser for Claude responses. How do I tell my tools' calls from server tool calls, and what is `toolset_name`?**

Check the block's `type`. In a beta Claude Messages API response, a `tool_use` block has `id`, `name`, `input` and an optional `caller`. It may also have `toolset_name`, an optional string or null: when the called tool is a member of a toolset, this field gives the toolset family. The value is 1 to 64 characters long and matches `^[a-zA-Z0-9_-]+$`.

Calls to server tools such as `advisor`, `web_search` or `web_fetch` arrive with the type `server_tool_use` instead. Those blocks have `id`, `name`, `input` and an optional `caller`.